# Checklist: adding typed schemas and tests to a project on the Anthropic Rust SDK

Work through these items when a Rust project uses the `anthropic` crate (public beta) for structured outputs or tools on the Claude API.

- [ ] **Derive schemas from Rust types.** The `schemars` Cargo feature generates JSON schemas from your types. For structured outputs, it provides `Messages::parse` and `JsonOutputFormat::for_type`. For tools, it provides `Tool::for_type` and `Tool::strict_for_type`. You will find the same methods on `BetaTool` and the other beta types.

- [ ] **Turn on the test helpers.** With `test-util`, the crate adds the `transport::mock` module, `Message::mock` and `beta().webhooks().sign`, all meant for testing code that calls the API.

```sh
cargo add anthropic --features schemars,test-util
```

- [ ] **Account for feature unification.** The crate always enables serde_json's `preserve_order` and `float_roundtrip`. Since Cargo unifies features, both reach your other dependencies too, as does the crate's default `log` feature.

- [ ] **List the beta items that you use.** Versions follow SemVer as Cargo defines it, but a minor release may change items in `beta` modules. Run your tests again after a minor upgrade if you depend on any of them.

- [ ] **Watch the changelog for compiler requirements.** A higher minimum Rust version arrives only in a minor release, names a compiler at least six months old, and is announced in the changelog three months in advance. Both periods may be shorter for a security fix, and pre-releases are exempt from this policy.